**Where Claude's commands execute in Claude Desktop on Claude for Government**

The place a shell command or a piece of model-written code executes depends on the mode. During a Code session for software development, it runs on the user's workstation, outside any virtual machine. During a Cowork task, or while Claude analyzes a file in Chat, it always runs in a dedicated virtual machine on the local device. That virtual machine is the Claude Desktop sandbox.